**A dial for thinking and tool-call depth**

An agent may reason at length and chain many tool calls on work that needs less of both. On the Claude API, both kinds of depth can be turned down or up without swapping in a different model. The control is the effort parameter, sent as `output_config.effort`. Some Claude models do not offer it, so a team should first check support on the exact model in use and only then schedule tests across effort levels.